**Q: Before I touch anything: if I run `deploy_managed_agent.sh` from commerce-agents without flags, it only shows me the request, right?**

Right. The script in anthropics/commerce-agents is a dry run by default. It resolves the merchant agent's manifest through `commerce_common.manifest` and prints the `/v1/agents` body:

```bash
scripts/deploy_managed_agent.sh merchant-agent/managed-agents/merchant-agent
```

A real deploy to the Managed Agents API (beta) needs the `--live` flag and two exported variables, your API key and the HTTPS URL of the MCP server you host:

```bash
export ANTHROPIC_API_KEY=<API_KEY>
export MERCHANT_MCP_URL=https://<YOUR_HOST>/mcp
scripts/deploy_managed_agent.sh merchant-agent/managed-agents/merchant-agent --live
```

The live run uploads the five skills, creates the agent and prints its id.